**Where "Quote generated: $100.00 per month" comes from**

A premium of 100 turns into the string "Quote generated: $100.00 per month" in Anthropic's Python insurance chatbot for the Claude API. Application code produces it by passing the `input` arguments of Claude's tool request to the local quote function:

```python
premium = get_quote(**func_params)
return f"Quote generated: ${premium:.2f} per month"
```

These lines run only when the requested tool name is `"get_quote"`; a different name raises "An unexpected tool was used". The method that makes this choice is `handle_tool_use(func_name, func_params)`.